The trial run printed nothing. Owen, a junior administrator, had fed a sample request into the script that will screen his team's agent traffic, and he couldn't tell whether the silence meant success.

The script is a request hook for Claude Code's self-hosted Agent Proxy, an executable named `request` that answers through its exit code. Right after the test command, run:

```sh
echo $?
```

The test succeeds when the hook exits 0 (pass), 2 (block), or 3 (respond) well within its timeout. On exit 3 it must also have written a complete HTTP response, because the proxy sends that output to the session byte for byte and adds nothing. Under the running proxy, any other exit code, a signal, exit 3 with no output, or a missed timeout makes the proxy answer 503.